**How many tests should a three-behavior task add?**

About three, if tests belong in the commit at all: roughly one focused test for each stated behavior, in files comparable in size to their neighbors. They belong there only when the task requested tests or the repository already has tests for that kind of change. Claude Fable 5.1 can still check its work by any method, including quick scripts that it discards and does not promote into permanent test files. These rules come from Anthropic's scope instruction for Claude Fable 5.1.